Planning a cautious upgrade, a team that automates a hotel's desktop reservation software wants to list both the old and the new desktop-control definitions in every call, then remove the old one later.

The Claude API does not allow that for computer use. The current computer toolset (`computer_toolset_20260801`, GA with no beta header) and the earlier `computer_20251124` tool (beta `computer-use-2025-11-24`) cannot share a request. Each request carries one form or the other.

A gradual rollout has to switch whole requests, along with the code that handles the calls. The earlier tool is an entry with `name: "computer"` and puts actions in `input.action`. The toolset names each call after its member tool, such as `left_click`, and expects results that echo `"toolset_name": "computer"`. The team can keep two code paths and pick one per request. Claude Opus 5 accepts both forms, in separate requests.